# Choosing a provisioning mode for Claude or Claude Console

Provisioning is how people become members of a Claude or Claude Console organization and how they stop being members. Three modes exist, and the plan determines which ones are open.

**Start with eligibility.** Just-in-time (JIT) provisioning works on Team plans, Enterprise plans and Console organizations. SCIM directory sync is narrower. It is offered to Enterprise plans and to Console organizations that either have their own parent organization or are joined to an Enterprise parent organization. A Team plan cannot use SCIM, and neither can a Console organization joined to a Team plan's parent organization.

**Keep Invite only if membership should be handled by hand.** This is the default. Adding people, removing them, and changing roles or seat types all happen manually in Claude or Console settings. A newcomer needs an invitation from an existing member, and having single sign-on (SSO) access does not make someone a member.

**Pick JIT if people should join when they first sign in.** Anyone assigned to the Anthropic app in the Identity Provider (IdP) is provisioned at first login. Without group mappings they receive the User role, each one takes an available seat, and later role or seat type changes are manual. Offboarding is only partly automatic: a person removed from the IdP app loses the ability to log in but stays on the user list until they try to log in or someone removes them.

**Pick SCIM if the member list should follow the directory.** SCIM adds and removes users from IdP assignments with no first login required. Without group mappings, everyone assigned to the IdP app is provisioned to every organization joined to the parent organization, removal from the app removes the user automatically, and roles and seat types are still edited by hand.